Outbound traffic from the servers of a bicycle parts shop is limited to a short list of hosts. The shop's price-comparison agent runs its tools on those servers, and the developer expects the firewall to decide which sites the agent can read.

The firewall governs only part of it. In Claude Managed Agents (beta), the web search and web fetch tools run on Anthropic's side, outside the sandbox. This holds for a cloud environment and equally for a self-hosted sandbox, where a worker program on your infrastructure carries out the bash and file tool calls. The shop's network policy sets the reach of commands that the worker runs, but web search and web fetch requests don't come from those servers. To limit them, the developer restricts the web search and web fetch domains instead.